**Q: How do I let users get bug fixes for my plugin's dependency but hold off on 2.2 until I've tested it?**

Constrain the dependency with a tilde range in your Claude Code plugin's manifest:

```json
{ "name": "secrets-vault", "version": "~2.1.0" }
```

For a dependency that comes from a git-backed source, `~2.1.0` means people who have your plugin installed keep getting `2.1.x` patch releases of `secrets-vault` and never move to `2.2`.

Moving forward is then your decision. Test your plugin against the newer release, and once it works, publish a new version of your plugin with a wider constraint. Users reach the newer dependency only through that new version of your plugin.